**Q: A Claude Code plugin had me sign in to a service through its MCP server. Now that I've uninstalled the plugin, that access is cancelled automatically, right?**

No. `claude plugin uninstall` does not revoke the sign-in tokens for a plugin's MCP servers, and those tokens can stay on your computer afterward. Go to the service you signed in to, and if it offers a list of connected apps, remove Claude Code from that list.

Consider the marketplace too, meaning the catalog Claude Code fetched the plugin from. If your distrust extends to whoever owns it, remove the marketplace as well. `claude plugin marketplace list` shows the source each marketplace was added from, which helps you identify it.